# How to ask the user for input with MCP elicitation

Elicitation is the Model Context Protocol (MCP) feature that lets a server obtain additional information from the user by way of the client. These steps follow the 2026-07-28 schema.

**1. Build an `ElicitRequest`.** Set `method` to `"elicitation/create"`. The `params` member has the type `ElicitRequestParams`, a union of `ElicitRequestFormParams` and `ElicitRequestURLParams`, so pick the form variant or the URL variant. The form variant is meant for non-sensitive information collected through a form in the client.

**2. Describe the form.** Write a `message` for the user and a `requestedSchema` for the expected fields. This request collects one required string:

```json
{
  "method": "elicitation/create",
  "params": {
    "mode": "form",
    "message": "Please provide your GitHub username",
    "requestedSchema": {
      "type": "object",
      "properties": {
        "name": {
          "type": "string",
          "title": "GitHub Username",
          "description": "Your GitHub username"
        }
      },
      "required": ["name"]
    }
  }
}
```

**3. Branch on `action`.** The client answers with an `ElicitResult`, whose `action` has three possible values. A value of `"accept"` means that the user submitted the form or confirmed the action. A value of `"decline"` means that the user explicitly declined. A value of `"cancel"` means that the user dismissed the request without making an explicit choice.

**4. Read `content` only when it can exist.** The submitted data matches the requested schema and appears only if `action` is `"accept"` and the mode was `"form"`:

```json
{"action": "accept", "content": {"name": "octocat"}}
```

Responses for out-of-band mode omit `content`. An accepted URL-mode elicitation returns `{"action": "accept"}` and nothing else.